**We're reusing an old agent harness with Claude Fable 5.2. Is there prompting guidance for that?**

*Our instructions were written for earlier Claude models, and I'd like official advice before rewriting them.*

Read the Prompting Claude Fable 5.2 guide, which applies to both Claude Fable 5.2 and Claude Mythos 5.2:

```
https://platform.claude.com/docs/en/build-with-claude/prompt-engineering/prompting-claude-fable-5-2.md
```

Instructions and harnesses written for earlier models are one of its topics. The others are effort, early stopping, approvals, code ownership, progress updates, subagents, built-up caution, and reports and refusals. The guide supplies prompt text along with its advice, and it gives the order in which to apply that advice, so follow that sequence as you revise your prompts.